A furniture maker distrusts any total she cannot trace. When a forecast gives her a net figure for the next month, she wants to see which payments add up to it without hunting through other tabs.

The Summary sheet of the XLSX workbook from the cash-flow-snapshot skill, in Anthropic's small-business plugin, is built for that check. It shows the 30/60/90-day forecast table with confidence bands, the low-to-high range around each estimate. Beneath each window's row, the skill tells Claude to expand inline sub-rows listing the individual transactions that make up the window. Inflows appear in green and outflows in red. The stated purpose is to make the estimates auditable without leaving the Summary sheet, so she can read the 30-day figure and the transactions behind it in one place.